**After porting to Claude Managed Agents, my own function never gets invoked. The Claude Agent SDK always called it for me. What did I miss?**

Automatic dispatch doesn't carry over. In the Claude Agent SDK, a function wrapped with `@tool` in Python or `tool()` in TypeScript is called by the SDK itself. In Claude Managed Agents (beta), that function becomes a `{"type": "custom", ...}` declaration on the agent, and the code behind it stays in your process. Calling it is now your client's job, in three steps:

1. Watch the session's event stream for `agent.custom_tool_use`, the event that signals the agent wants your tool.
2. Run your function yourself.
3. Send the output back explicitly in a `user.custom_tool_result` event.

This applies to custom tools only. Built-in tools run automatically inside the session sandbox.